A Mac administrator heard that a startup program's own copy of Claude Code may be a few patch releases off from what the desktop app expects. He wants to know whether his fleet can count on that.

The tolerance in Claude Desktop on 3P is for a corporate launcher, the organization's program that starts Claude Code, that has to run its own copy on an SSH host. In four cases, Claude Desktop accepts only the version that it passed:

* The launcher is on the device itself.
* `sshHostProgramsPreinstalled` is `true` on the device.
* The device's configuration comes from the Enterprise Admin Console.
* The device runs a Claude Desktop version before 18.35363.0.

His local Mac sessions fall under the first case, so the launcher there should run the engine at the path that Claude Desktop passes.